**What to ask for the day before a meeting**

Four things belong on a sheet for tomorrow's sales meeting: where the deal is, what the buyer cares about, the two or three asks to make on the call, and the likely objections with the seller's response. A Claude Cowork user gets them by stating the meeting ("I'm meeting Northwind tomorrow"), naming the Salesforce record, the last three Gong transcripts and the mutual action plan as inputs, and telling Claude to "write the prep sheet." Those pieces together make up the example call prep prompt from Claude Academy.